`google-merchant-center` and `klaviyo` are two skills in Windsor.ai for E-commerce, a Claude marketplace plugin. The `google-merchant-center` skill analyzes and updates Google Merchant Center products, covering the product feed and Shopping results such as clicks, impressions and CTR (click-through rate) by product. The `klaviyo` skill analyzes Klaviyo email and SMS performance and manages flows, covering campaigns, flows, lists and metrics such as opens, clicks, conversions and revenue.